**`items.tools` in the `anthropic_beta_agents` data source**

`items.tools` is the Attributes List of tools on each agent that the `anthropic_beta_agents` data source returns. The data source belongs to the Anthropic Terraform provider, which is in public beta. An entry of the list has three nested attributes, all read-only: `agent_toolset_20260401`, `custom` and `mcp_toolset`.

```text
items.tools  (Attributes List)
  agent_toolset_20260401  (Attributes)
  custom                  (Attributes)
  mcp_toolset             (Attributes)
```